If a custom tool in a Python Agent SDK app returns `resource_link` blocks and `tool_use_result` on the `UserMessage` still shows no `resourceLinks` key, check where the tool runs. The key is produced for tools on external MCP servers (Python SDK 0.2.150 and Claude Code v2.1.257 or later). Link blocks from an in-process tool are converted to text by the SDK before the result reaches the CLI, which is why tools defined with `tool()` never yield the key.